**Is the Messages API only production-grade on Anthropic's own endpoint?**

*A colleague insists that the Claude Messages API is still a preview on the cloud providers and only stable on Anthropic's API. True?*

Your colleague is mistaken. The Messages API, which gives direct prompting access to Claude models, has stable status on all of these platforms:

- Claude API
- Amazon Bedrock
- Amazon Bedrock (bedrock-runtime)
- Claude Platform on AWS
- Claude Models on Google Cloud (Anthropic managed)
- Claude Models on Google Cloud (Google managed)
- Microsoft Foundry

Both Google Cloud variants and both Amazon Bedrock entries are on that list, so none of them is a preview for this API.